Tomás maintains a data pipeline in a repository where the committed Claude Code settings file, `.claude/settings.json`, contains this line:

```json
{
  "model": "claude-sonnet-5"
}
```

He prefers Opus for his own work, so he edits the shared file each morning and reverts it before committing. He has already forgotten the revert once.

The project local settings file is meant for this. Claude Code applies `.claude/settings.local.json` on top of the committed `.claude/settings.json`, and it affects one person in one project. Tomás creates it inside the project with:

```json
{
  "model": "claude-opus-5-5"
}
```

His sessions now use `claude-opus-5-5`, his teammates stay on `claude-sonnet-5`, and no commit is needed. Because he made the file by hand, he should add it to `.gitignore` himself if Claude Code hasn't written to it yet.